**Retry groups after a `500`, `503`, or lost response**

Retry safety in the Claude Enterprise Plugins API depends on the kind of request that failed:

| Request | After a `500`, `503`, or lost response |
| --- | --- |
| Read, validation, served-version change, setting an installation setting or marketplace default | Safe to repeat. |
| Upload | Might have been stored; check before resending. |
| Plugin deletion or installation-setting removal | A repeat returns `404` if the first request succeeded. Count that as success when the IDs are right. |